# Questions and answers: when something vanishes in the Claude Code VS Code extension

**A command my teammate uses doesn't exist for me. Why?**
There are two things to check in the Claude Code VS Code extension. The command or button may need the **New Look** setting, or may change with it. Your extension may also be too old, because features and commands have minimum versions. Update it in VS Code's Extensions view.

**How do I know which Claude Code version my extension contains?**
Look at the extension's version number. It is the same as the version of Claude Code bundled with it.

**The Claude icon is gone, and I run several AI extensions. Could they be related?**
A conflict is one of the things to rule out. Turn off the other AI extensions temporarily and see whether the Claude icon appears.

**I sent a message, saw a notice about removed invisible characters, and got no reply. Did the message go out?**
No. When that notice appears on sending, nothing was sent, and the cleaned version of your text is waiting in the prompt box.

**I pasted text and saw `Removed 3 invisible characters from the pasted text`. Is that the same situation?**
It's a different one. This message, whatever count it gives, reports that the pasted text went in with those characters left out.